*I assumed "Zero Trust for AI Agents" only covers initial setup, like getting the baseline controls in place. Is that right?*

No, its stated scope is wider than setup. The claude.com guide "Zero Trust for AI Agents" says it shows how to apply Zero Trust to agentic deployments while addressing current threat vectors, the routes an attack can take. By its own account, the coverage starts with establishing secure foundational capabilities through a tiered framework, which is the baseline work you have in mind. It then extends to "running defensive operations at the speed autonomous threats demand." So the guide claims to address both the groundwork for enterprise AI agents and the ongoing work of defending them once they are running.